**Q: I almost always tweak lesson plans before I teach them. Do the k12-teacher-skills rubrics have anything about helping a teacher know what's safe to change?**

They do. A criterion called "designed for teacher adaptation" sits in the Output/Formatting (O) bucket of the rubrics in Anthropic's k12-teacher-skills repository. It says teacher-facing outputs should explicitly note which elements are non-negotiable and why. The elements it names are curriculum sequence, grade-level demand and discourse structure. The stated purpose is to give teachers who want to adapt a lesson a principled basis for knowing what to preserve, so the output should supply the reason along with the label.